A developer inherits a recipe-planning app whose backend sends every request with the model ID `claude-opus-5`. The app works, and she wants to know whether she is running something outdated or something broken.

That ID belongs to Claude Opus 5, which Anthropic released on July 24, 2026. Its lifecycle status is Active (legacy). "Active" means her requests are still served, so nothing has failed. "Legacy" means it is no longer the current Opus model, a position now held by Claude Opus 5.6.

She can leave the recipe app running on `claude-opus-5` today, but Anthropic advises developers on Claude Opus 5 to consider migrating to Claude Opus 5.6. A migration guide describes what changes when moving from Claude Opus 5 to Claude Opus 5.6, and that guide is where her upgrade planning starts.